Marcus manages a construction schedule and has connected Claude to his planning service. He is happy for Claude to look things up, but he noticed the service offers several other actions that he never meant to hand over.

Tool permissions in Claude's connector settings handle this. A remote MCP (Model Context Protocol) server, linked to Claude through a Custom Connector, often exposes multiple tools with varying capabilities. Marcus goes back to Settings, opens "Connectors" and clicks the connected server. On that screen he can enable or disable specific tools, set usage limits and configure other security parameters. He leaves the tools he wants switched on and disables the rest, which ensures that Claude performs only the actions he has explicitly authorized.